**Moving a thinking-plus-tools agent to a cloud platform**

*I prototyped an agent that reasons between tool calls on the Claude API. We may end up on AWS, Google Cloud or Microsoft. Where is this available, and what's its status?*

Anthropic's tutorial on thinking across tool calls marks the feature as stable on seven platforms:

- Claude API
- Amazon Bedrock
- Amazon Bedrock (bedrock-runtime)
- Claude Platform on AWS
- Claude Models on Google Cloud (Anthropic managed)
- Claude Models on Google Cloud (Google managed)
- Microsoft Foundry

All three clouds that you named are covered, and none of the entries is labeled beta. The feature is also eligible for zero data retention (ZDR), with the caveat that restrictions apply to Covered Models.